`templates/settings.json` is the Claude Code Migration Kit's settings file holding its bans, or "denies". The human copies it to the target repo's `.claude/settings.json` before prompt 03, because the pilot run in Step 2 needs the denies live. It stays active through Step 4 (prompt 05), and the test denies are re-activated for the fix loops of Step 6. Prompts 03 and 04 verify that the file exists and stop without it. In one early test run this installation step was silently skipped and nothing caught it.